A public library runs a monthly discussion group, and an intern spends hours finding an article, reading it and writing a sourced handout. This month's topic is quantum computing. The library's developer wonders how much of that could be a single call.

One Messages API request with both the web search tool and the web fetch tool enabled covers it. Given the message "Find recent articles about quantum computing and analyze the most relevant one in detail", `claude-opus-5-6` works through four steps:

1. It searches the web for relevant articles.
2. It selects the most promising results.
3. It retrieves their full content with web fetch.
4. It writes a detailed analysis with citations.

The request lists `web_search_20250305` and `web_fetch_20250910` in `tools`, with citations enabled on the fetch tool. The fetched text that enters the context is billed at standard token prices.